Amadeus Travel Builder is a plugin for Claude made by Amadeus. The Claude marketplace lists it under two categories, Travel and APIs. Its developer tier is Verified, the label given to plugins from developers whose identity Anthropic has verified. The plugin is used to build applications with travel-related capabilities on live Amadeus data through the Amadeus Travel Builder APIs.